**New to this, so maybe it's obvious: did Deepgram say that what sets Claude apart is the stuff around the model, more than the model alone?**

Yes, that was the view of Kris Efland, Deepgram's VP of Engineering. In Anthropic's case study on the speech-model company he said, "The differentiator is the ecosystem with Claude Code, Cowork, MCP, skills, and subagents." MCP stands for Model Context Protocol, which Deepgram used to connect Claude Code to systems such as Slack and GitHub, and skills were reusable solutions stored as `SKILL.md` files. Model quality still counted, as it was among the main criteria in Deepgram's bake-off of Claude Code against other coding agents. Efland added that Deepgram had not reached that depth of integration with any other provider.